SuperLawyer, Law&Company's Claude-powered AI legal assistant in South Korea, drew comments from two lawyers in Anthropic's case study. A partner attorney with 15 years of experience said, "Tasks that used to take 3 hours to 2 days now take minutes, allowing me to devote more time to high-priority tasks." A solo practitioner said the product enables the modularization of case handling, and compared it to a single developer using Claude being as effective as a team of 10 junior developers.